**Provisioning the road trip planner's Managed Agents resources**

Before the road trip planner quickstart (anthropics/claude-quickstarts) can run, it needs an environment, a vault, a reviewer agent and a planner agent, with their IDs stored in `claude-lock.json` for `src/lib/resources.ts` to read. The vault also needs both vendor keys as credentials; any key already present is not added again. Creating the resources is the job of this command:

```
ant apply --yes agents environments vaults
```

One script runs that command and then adds the credentials: `./agents/setup.sh`, which depends on `jq` and ant 2.0 or later.